**Sentry's `stats_v2` endpoint**

`GET /api/0/organizations/{org}/stats_v2/` is Sentry's organization-level stats endpoint, and it has two required parameters. `groupBy` is repeatable and takes `project`, `outcome`, `reason` or `category`; `field` takes `sum(quantity)` or `sum(times_seen)`. It also accepts `interval` (`1h` or `1d`) and `category` (`error`, `transaction`, `attachment`, `replay`, `profile`, `monitor`). The sentry-api skill in Anthropic's claude-tag-plugins repository describes `GET /api/0/projects/{org}/{project}/stats/` as the legacy endpoint for project event counts.

```
GET /api/0/organizations/{org}/stats_v2/?groupBy=outcome&field=sum(quantity)&interval=1d
```